The `certificates.setupTokenSecret` value needs no edit when you clean up after setup of a Claude Enterprise MCP tunnel on Helm. A running install doesn't need its setup token, so you delete the Secret that stored it, using the install's own name if it isn't `mcp-tunnel`:

```bash
kubectl -n mcp-tunnel delete secret tunnel-setup
```

Keep the value as it is for that install, because later upgrades and syncs work without the Secret. An Owner still has to revoke the token, which deleting the Secret doesn't do.